A company that sells a PHP helpdesk package for schools gets a questionnaire from a reseller: which clouds can the built-in Claude reply drafting run through? The developer needs a complete list before answering.

The Anthropic PHP SDK talks to the Claude API directly and also supports six cloud platform integrations, each with its own client class:

- Amazon Bedrock (`bedrock-mantle`): `Anthropic\Bedrock\MantleClient`
- Amazon Bedrock (`bedrock-runtime`): `Anthropic\Bedrock\Client`
- Claude Platform on AWS, in beta: `Anthropic\Aws\Client`
- Claude Models on Google Cloud (Google managed): `Anthropic\Vertex\Client`
- Claude Models on Google Cloud (Anthropic managed), in beta: `Anthropic\GoogleCloud\Client`
- Microsoft Foundry: `Anthropic\Foundry\Client`

The answer to the reseller can name all six, with the two beta clients marked as beta. The helpdesk picks the class that matches each customer's platform.